An IP allowlist (beta) is one set of IP ranges that applies across an entire Claude organization. For every covered request, Anthropic compares the public IP address with the list and denies the request when the address isn't allowed. An organization admin or owner creates the list in settings; in Claude Enterprise, that job belongs to owners and primary owners. The Admin API offers a way to change the list from the organization's own systems.